The Government Entities provision of Specialized Access, an access level in Anthropic's Cyber Verification Program, is not limited to FISMA. Its named route is a FISMA Authority to Operate with an annual independent Inspector General assessment against NIST SP 800-53, and it accepts an equivalent national scheme in place of that route. The equivalent scheme satisfies the same three requirements: Managed Devices and Malware Protection, Background Checks, and Incident Procedure. All other requirements still bind the government entity.